An oncology fellow has written twenty pages on the history of an investigational drug and pasted the opening paragraphs right beneath the heading of the protocol's second chapter. Her mentor points her to the NIH/FDA clinical trial protocol template, an asset of the clinical-trial-protocol skill in Anthropic's `anthropics/healthcare` repository.

For Section 2, Introduction, the template instructs that no text be entered directly under the heading. Content goes under the relevant subheadings, such as 2.1 Study Rationale and 2.2 Background. These subsections should hold the relevant background information and the rationale for the clinical trial, as a brief overview of, for example, approximately 3-7 pages. Referring to the Investigator's Brochure (IB) for more detail is also appropriate.

The fellow moves her opening paragraphs into the subsections, shortens the material toward that length and directs readers to the IB for the rest.